Leave older key versions enabled after you give your key fresh material in your key management service (KMS). Apart from that, the change calls for no action in Claude and leaves nothing to reverse, and its timing is up to you. Under Claude's customer-managed encryption keys (CMEK), this operation is key rotation. It stays within the same key, unlike switching a workspace or organization to a different key, which isn't possible.